**Deciding which arguments to set on `anthropic_beta_vaults`**

The `anthropic_beta_vaults` data source in the Anthropic Terraform provider (`anthropics/anthropic`, public beta) lists vaults in a read-only `items` list. Each of its arguments answers one question.

*Is the whole list needed?* If so, omit `max_items` or give it 0; either way, every item is fetched. A positive number sets the maximum number of items to fetch.

*Should archived vaults be listed?* They are excluded unless `include_archived` is set to `true`, since its default value is `false`.

*Does the request need more beta values?* There is no need to list `managed-agents-2026-04-01`, because the data source sends it in the `anthropic-beta` header on every request. Values that the provider's own `betas` supply are sent as well. The data source's `betas` argument, a List of String, is for further values beyond those two sources.

The configuration below fetches at most 20 vaults, keeps the defaults for the other arguments, and maps each vault's ID to its name and metadata:

```hcl
data "anthropic_beta_vaults" "sample" {
  max_items = 20
}

output "vaults_by_id" {
  value = {
    for v in data.anthropic_beta_vaults.sample.items :
    v.id => {
      name     = v.display_name
      metadata = v.metadata
    }
  }
}
```

`id` works as the map key because it is the vault's unique ID, written in the form `vlt_...`. `display_name` supplies the human-readable name, and `metadata` is a Map of String containing whatever arbitrary key-value pairs are attached to the vault.